**Getting earlier answers when background work starts another turn**

In a `claude -p` run, background work can start another turn after Claude has already answered. A script that reads Claude Code's JSON output may want those previous answers too. Claude Code 2.1.353 (December 18, 2026) made them available in the output of the command below, under the name `earlier_results`.

```bash
claude -p --output-format json
```